A field biologist is packing an older laptop for a week at a research station with no connection. She plans to annotate papers with Claude's PDF tooling and wants to know what the plugin itself demands of her machine.

The PDF Viewer plugin, in Anthropic's anthropics/knowledge-work-plugins GitHub repository, lists two requirements. The first is Node.js 18 or later, written in its README as `Node.js >= 18`. The plugin uses a local MCP server, `@modelcontextprotocol/server-pdf`, which runs on her machine via `npx`. The second is internet access for remote PDFs, such as those from arXiv.

She should confirm that the laptop's Node.js version is at least 18. At the station she could not open papers by remote URL. The plugin also accepts local files, given as file paths in her working directory.